**I keep my finances in PocketSmith. Is there a way to just ask Claude about them in ordinary language?**

Yes. PocketSmith Complete Access is a connector listed in the Claude marketplace that links Claude to your PocketSmith account. PocketSmith, the maker of the personal finance software, describes it as giving Claude full secure access to your data, and that data is live. Once it is connected, you work with your finances in plain language. You can search and categorise transactions, track your budgets, analyse spending trends, forecast your net worth and monitor your cashflow.